Who to approach about HIPAA readiness for the Claude API depends on the agreement needed. A negotiated business associate agreement (BAA) goes through the Anthropic sales team. With Anthropic's standard BAA, an eligible organization handles it directly, and the person who reviews and executes the agreement is an organization admin, so anyone unable to reach the page or see the option asks an admin. The step takes place in the Claude Console on the Data privacy page, `platform.claude.com/data-controls/privacy`.